A developer at a travel agency is moving an expense bot off the OpenAI Agents SDK. The old bot refused messages with no dollar amount and checked that each answer contained a decision, and she wants both checks kept. In the Claude Agent SDK for Python, these guardrails become plain functions called inside her run function. The input check goes first and returns before any `ClaudeSDKClient` opens. The output check runs on the final result and shows its override message when it fails.

```python
import re
from claude_agent_sdk import ClaudeSDKClient

def has_dollar_amount_check(user_input):
    if re.search(r"\$\d+", user_input):
        return True, None
    return False, "I need a dollar amount to process this. Please include one (e.g., '$47')."

def has_decision_check(result):
    # Permissive stem match; tighten for production
    if re.search(r"\b(approv|flag|review)", result, re.IGNORECASE):
        return True, None
    return False, "I couldn't reach a clear approve/flag decision. Please resubmit."

async def run_claude(msg):
    allowed, rejection = has_dollar_amount_check(msg)
    if not allowed:
        print(rejection)
        return
    messages = []
    async with ClaudeSDKClient(options=expense_options) as client:
        await client.query(msg)
        async for event in client.receive_response():
            messages.append(event)
    final = messages[-1].result
    ok, override = has_decision_check(final or "")
    if not ok:
        print(override)
        return
    print(final)
```

Here `expense_options` is the agent's `ClaudeAgentOptions` object. The `or ""` hands the check a string even when the result is missing.